`RECORDS` is the dictionary behind the `get_record` tool in Anthropic's Python inventory agent for the Claude API. It maps IDs to made-up product and supplier records. The tool executes in the developer's own code: the program takes the ID from `block.input["id"]` and looks it up. An ID with no entry produces the tool result "Not found".

```python
RECORDS = {
    "MUG-7": "stock: 140, weekly sales: 45, supplier: SUP-2",
    "SUP-2": "lead time: 4 weeks, minimum order: 200 units",
}

RECORDS.get(str(block.input["id"]), "Not found")
```